Priya maintains a Claude Code plugin for her team's large Go monorepo. Its language server needs about ninety seconds to get going each morning, and she wants Claude's first code lookups to wait for it.

A language server (LSP server) gives Claude diagnostics and code navigation, and a plugin declares it in `.lsp.json` or under the `lspServers` manifest key. For a server that starts slowly, Priya should leave `startupTimeout` out of the server's entry and set `requestTimeout` higher than the time the server takes to answer the initialize request. Without `requestTimeout`, requests time out after `60000` milliseconds, which is shorter than her server's startup.

```json
{
  "gopls": {
    "command": "gopls",
    "args": ["serve"],
    "extensionToLanguage": {
      ".go": "go"
    },
    "requestTimeout": 120000
  }
}
```

The entry contains no `startupTimeout`, and its request limit exceeds her ninety-second startup.